**Can I use the email-agent demo's payment reminder action for any customer by passing a recipient?**

Not as written. The example TypeScript template `send-payment-reminder-to-acme.ts` in the email-agent demo (claude-agent-sdk-demos repository, v2 Actions specification) has the id `send_payment_reminder_acme` and targets ACME Corp only. A template is a reusable pattern for a one-click action, and this one sends a reminder for overdue invoices to an address hard-coded in its handler:

```typescript
const acmeEmail = "accounts.payable@acmecorp.com";
```

Its `parameterSchema` has no recipient property. It requires four parameters: `invoiceNumber`, `amount` and `dueDate`, which are strings, and `daysPastDue`, which is a number.

```typescript
required: ["invoiceNumber", "amount", "dueDate", "daysPastDue"]
```

Note that `amount` is a string such as `'$5,000'`, not a numeric value.